**What can be saved, and when: session data in self-hosted Claude Managed Agents**

Several maintenance actions on a self-hosted Claude Managed Agents server destroy data permanently. Each has a last moment at which a copy or a pause still helps.

*Deleting a session with a memory store.* Changes that the sandbox hadn't saved are gone for good. The protection is sequence: wait until the session isn't `running` (the server can refuse to archive it otherwise), copy the `/workspace` files you need, archive it, wait 2 minutes, and only then delete. The copy comes before archiving because archiving removes the volume.

*Removing a volume on a full disk (Docker Compose).* `docker volume rm <volume-name>` permanently deletes the volume's files. You choose the volume from `docker system df -v`, where a session's volume is called `<project>-ws-<session-id>`, taking one from a session you no longer need. Locate its container with `docker ps --filter label=cma-server.session=<session-id>` and stop it with `docker stop`, which also removes it. Any session that is filling the disk gets stopped the same way.

The copy is optional, and it belongs between stopping the container and deleting the volume. A full disk makes copying through a container fail, so on Linux read the volume directly and write to a different disk:

```bash
(umask 077 && sudo tar \
  -C "$(docker volume inspect -f '{{.Mountpoint}}' <volume-name>)" \
  -cf - . > <file-on-another-disk>)
```

Check and unpack the archive afterward.

*Pruning Docker volumes.* Leave this out of your routine, because it can delete the files of sessions that are still live.